**Step 5.5: Counterparty diligence**

Step 5.5 in the send mode of Anthropic's ip-legal cease-desist skill (claude-for-legal repository) is counterparty diligence, labeled a required precondition. It applies to every cease-and-desist (C&D) letter and is not conditional on whether the counterparty looks big. The skill's stated reason is that every C&D assertion carries declaratory-judgment (DJ), fee-shifting and bad-faith exposure calibrated to who the recipient is. No draft is written until the user has seen the diligence and confirmed they still want to proceed.